**Do I have to build a whole client app just to see whether my MCP server works?**

I wrote my first MCP (Model Context Protocol) server in Python, and I don't want to build a chat app around it just to check that it runs. Is there a shortcut?

**Answer:** Use the MCP Inspector. It comes built into the Python MCP SDK and runs in your browser. With it, you can test and debug your server in real time, and the server never has to be connected to a full application. Activate your project's Python environment and launch it against your server file:

```bash
mcp dev mcp_server.py
```

Be aware that `mcp dev` now starts version 2 of the inspector, which needs Node.js 22.19 or later.